Transparency logs work by two rules. Entries are only ever appended, and whenever the log grows, its operator signs a checkpoint, a short statement that commits to every entry so far through a Merkle tree hash. A verifier who kept a checkpoint covering an entry will notice if that entry is later removed or rewritten. Certificate Transparency and the Go module checksum database are built on this technique, and so is the beta log that Anthropic maintains for Access Transparency events on Claude Platform.